**I thought every tool in the Agent SDK workshop breakouts was tied to a particular JSON file. How would an agent look through a codebase, then?**

The `code` tool category isn't tied to a named JSON file. It reads from any directory, which makes it the fit for codebase exploration in the Agent SDK workshop (anthropics/agent-sdk-workshop). Categories such as `schedule` and `support` do read specific files like `calendar.json` and `tickets.json`, which is probably where the impression came from.

A tool category is a group of pre-built tools, and `code` contains three: `list_files`, `read_file` and `search_code`. Enable it in the breakout's Python `config.py`:

```python
TOOL_CATEGORIES = ["code"]
```

Under the `mcp__<category>__<tool>` naming pattern, the search tool's full name is `mcp__code__search_code`.